**What blocks a one-turn `xhigh` boost in Claude Code**

Placement, effort limits, and model choice can each keep a new turn from rising to `xhigh` effort, and the symptom is an `ultrathink` keyword without its rainbow colors. Text inside quotes, brackets, a path, or a command, or a prompt beginning with `/`, needs retyping. A `CLAUDE_CODE_EFFORT_LEVEL` under `xhigh` should be unset, your `maxEffortLevel` cap lifted to at least `xhigh`, and an organization limit raised by an admin. For the model, `/model` can switch you to Fable 5.1 or later, Haiku 5.5, or version 5.5 or later of Opus or Sonnet.